**Can Claude look things up online and show where the information came from?**

*I'm new to the Claude API. My app answers questions about recent news, and users want sources. Is there something built in?*

Yes. The web search tool on Claude Platform lets Claude search the web and cite the results it finds. It is a server tool, meaning the API runs the search for you. Add it to the `tools` list, as in this Python SDK example:

```python
import anthropic

client = anthropic.Anthropic()

response = client.messages.create(
    model="claude-opus-5-6",
    max_tokens=4096,
    messages=[{"role": "user", "content": "Find recent quantum computing breakthroughs"}],
    tools=[{"type": "web_search_20250305", "name": "web_search", "max_uses": 10}],
)
```

The response contains a `server_tool_use` block for the search call and a `web_search_tool_result` block with its result. You don't send a `tool_result` back for the search.